A team planning its traffic might read a published Claude API number as throughput it is promised. The number is a ceiling on allowed usage and carries no guarantee of a minimum. Such ceilings exist so that abuse is prevented, capacity is managed, organizations do not overspend by accident and users get a fair share of resources, while typical usage patterns are disturbed as little as possible. They take the form of the Claude API's spend limits and rate limits.